A developer building a market-briefing tool needs one helper that looks things up online and two that work from uploaded files. She wants to see what to pass as each helper's tool list.

The Claude Cookbook multiagent recipe for Claude Managed Agents (beta), published May 3, 2026, has the same split and uses the `agent_toolset_20260401` toolset type for every specialist subagent. Its web researcher adds a `configs` list naming `web_search` and `web_fetch`. Its file-reading subagents, the case-study picker and the pricing modeler, pass the toolset with no `configs`:

```python
research_tools = [
    {
        "type": "agent_toolset_20260401",
        "configs": [{"name": "web_search"}, {"name": "web_fetch"}],
    }
]
file_tools = [{"type": "agent_toolset_20260401"}]
```

Each list goes in the `tools` argument of `client.beta.agents.create` in the Python SDK, alongside `betas=["managed-agents-2026-04-01"]`. Following the recipe, her online helper takes `research_tools` and the other two take `file_tools`.